**How far into the request do you need to look?**

Only as far as the earliest thinking block that failed the prefix check. Set `system`, `tools`, and the `messages` leading to that block against what they were at the time it was produced. Should all thinking blocks be flagged, `system` and `tools` are the first suspects. For the location, prefer a value that always reflects your array as sent over the position quoted in the Claude API's 400 error. That value is the `path` of the first `prefix_binding_mismatch` entry in `input_transformations`, returned on models such as `claude-sonnet-5-6` with the `thinking-binding-controls-2026-08-01` beta header.